Tomasz, an embedded engineer, turned Claude Code up to its deepest reasoning setting to chase an intermittent crash and kept using it for ordinary feature work. Now he runs into his usage limits sooner than he used to.

The setting is the effort level, chosen with the `/effort` command in Claude Code, and its two top levels serve different jobs. The **xhigh** level suits complex coding and agentic work: it gives deeper reasoning than **high** without the full token cost of **max**. The **max** level suits hard debugging or architecture decisions, where Claude should reason for as long as it needs. Max burns through usage limits faster, so it should be activated per session.

Tomasz can run `/effort` and pick max in the session devoted to the crash, then use xhigh for his complex multi-file changes.